**One status, several meanings: `400` in the Claude Tag credential endpoints**

A client for the Claude Tag API (beta, Claude Enterprise organizations only) can't handle a failed credential request from the HTTP status alone. Several different problems return `400`. Some carry an error code, a short string that names the cause, and some carry none.

`credential_limit_exceeded` describes the Bundle, the container that holds the credentials. It appears when a request tries to add a credential to a Bundle that already has 100. A script that counts only its own creations can hit it sooner than expected, since credentials that people added fill the same 100 places. Editing the request body won't help.

`credential_read_only` describes an existing credential. Consider a scheduled job that rotates a secret, meaning it sends a new one in an update. The job created the credential itself, and later someone changed it in claude.ai in a way that made it read-only. The API can no longer rotate that secret, and the job's updates now fail with this code. The change has to be made in claude.ai.

The third case has no code. When a field breaks its limit on length, number of entries or range, the response is `400` with no error code. A `display_name` of 256 characters produces it, because the maximum is 255. That field is measured in characters, while the length limits on other text, including `username`, `password`, `key` and each `path_prefixes` entry, are in bytes.

A handler therefore needs a branch for a missing code, and that branch should compare the fields that were sent with their limits.